An editor or a shell prompt can invoke `git` without you typing it, and that matters when you open files rescued from a session in self-hosted Claude Managed Agents. An agent wrote everything in the session's `/workspace` directory, which makes the copied files untrusted. Pick an empty directory for unpacking and keep `git` away from it by every route, direct or indirect. To verify that the copy captured what you wanted, print the archive's file list with `tar -tf`. On Docker Compose, where archives are named after the session ID, that looks like this:

```bash
tar -tf "workspace-$session.tar"
```